**Check the CLI version when a deployment refusal makes no sense**

Your team confirms that no one touched the deployment, and still `ant apply`, which syncs Claude API resources from files, won't proceed. One possible cause is the installed `ant` CLI: some older versions mistake the deployment response's `async_tools` field for an edit. Updating to 2.18.0 or later avoids that. Those versions do refuse a deployment whose pause state changed since the last apply, even through the server's pause after a failed run. Rule out other people's changes before adding `--force`, and add it only for that run.